When someone adds a connector in Claude and sees no offer to sign up with their Claude account, two explanations are worth checking. The developer may not yet have asked Anthropic to enable the offer for the listing. The person may also belong to a group that is never shown it, for example users of the Claude mobile apps or members of a Claude Enterprise organization. The offer in question is the **Continue with Claude** dialog box of Sign in with Claude, a beta feature.